**The session still runs after an interrupt request returns**

A returned send call doesn't prove that an agent has stopped. In Claude Managed Agents (beta), the return means only that your events entered the queue. Any model response being generated is cut off at once, but active tool calls can delay the moment the interrupt is applied. In the meantime the session status reads `running`. The pending state is visible on the `user.interrupt` event too, whose `processed_at` timestamp holds `null` up to the point when the agent applies it.